# Exercise: valid and invalid values for self-hosted Agent Proxy settings

The self-hosted Agent Proxy for Claude Code reads environment variables at startup. Some configure the request hook, which the proxy runs and shows request bodies to, and others concern cloud metadata services. Decide whether each line is acceptable.

```bash
SELF_HOSTED_AGENT_PROXY_HOOKS_DIR=hooks                          # 1
SELF_HOSTED_AGENT_PROXY_HOOK_TIMEOUT_SEC=300                     # 2
SELF_HOSTED_AGENT_PROXY_HOOK_MAX_PROCESSES=1024                  # 3
SELF_HOSTED_AGENT_PROXY_HOOK_MAX_BODY_BYTES=0                    # 4
AWS_EC2_METADATA_SERVICE_ENDPOINT=http://metadata.example.com    # 5
GCE_METADATA_HOST=fd00::10                                       # 6
GOOGLE_APPLICATION_CREDENTIALS=/etc/agent-proxy/gcp-credentials  # 7
```

**Answers**

1. Wrong. The hooks folder is given as an absolute path, and the variable has no default.
2. Wrong. One run of the request hook can be allowed 1 to 240 whole seconds; the default is `30`.
3. Acceptable. It is the top of the range, 1 to 1024, for hook runs in progress together; the default is `64`.
4. Acceptable, but `0` doesn't hide bodies. It shows the hook every body whole. The default shows at most 64 MiB, and any other limit is written as a whole number of bytes.
5. Wrong. This AWS setting, unset by default, locates a moved instance metadata service with an `http://` or `https://` URL, and the host must be an IP address. A host name is refused.
6. Wrong. An IPv6 address needs brackets, as in `[fd00::10]`. This Google Cloud setting defaults to `169.254.169.254`, allows an optional port and also refuses host names.
7. Acceptable. The credential file provides the proxy's Google Cloud identity in place of the metadata server.

The proxy keeps session traffic away from the addresses set in both metadata variables.